The owner of a small online shop for digital goods would like to list a handsome free typeface as a paid download, on its own. If the font is under the SIL Open Font License 1.1, as are those listed in THIRD_PARTY_NOTICES.md in Anthropic's anthropics/skills repository (Gloock and Young Serif among them), she cannot. Condition 1 reads: "Neither the Font Software nor any of its individual components, in Original or Modified Versions, may be sold by itself." Font Software means the files released under the license. Selling a single component is barred in the same way as selling the whole set, and altering the font first does not lift the rule. Condition 2 does allow a sale together with software, provided each copy contains the copyright notice and the license.